**Q: Nobody monitors our weekend batch on Claude Managed Agents. The toolset is on `auto`, and sometimes a tool call sits there waiting. Approving everything seems like the fastest way to keep it moving. Any objection?**

Yes. Never answer `allow` to every paused call. Under the `auto` permission policy, a tool call can pause until your application gives a decision, and that decision comes from the loop that streams the session's events. In the PHP SDK, a paused call shows up as an `agent.tool_use` or `agent.mcp_tool_use` event whose `evaluatedPermission` is `'ask'`. For a run with no person watching, such as your weekend batch, have the loop reply `deny` to each of those pauses.